When Claude Code can't read the Windows registry for managed settings, critical-path removals continue to get their usual prompt or denial in `bypassPermissions` mode despite `CLAUDE_CODE_EVEN_MORE_DANGEROUSLY_SKIP_PERMISSIONS`. This state can end mid-session, because a successful later registry read activates the variable without restarting Claude Code. The startup line describing it reads `has no effect while the Windows registry cannot be read for managed settings`. The variable needs v2.1.311 or later and lets commands like `rm -rf ~` run without asking, so it fits only isolated environments you can afford to lose.